**Tracing a tool call back to the reply that made it**

Gareth supports a sales team that uses Cowork. He sees three permission decisions in one session's logs and wants to know whether a single model response produced all three calls.

The `tool_decision` event in Cowork's OpenTelemetry monitoring (Team and Enterprise plans) answers this through `request_id`, the API request identifier of the model response that contained the tool call. Gareth groups the decisions by that attribute, and calls sharing a value came from the same response.

His query has to tolerate gaps. The attribute is absent when the response has no request ID, and also when no model response contained the call. Version matters as well: Claude Desktop 4.16336.0 and later send `request_id` on this event, so Gareth checks the `service.version` resource attribute, the Claude app version, when the field is missing.